Partway through a session, a tooling engineer sees shapes in his die model that he never requested, and a simple attempt to read a value fails with "cannot modify." The design-space-explore skill in Anthropic's Claude for Manufacturing plugin lists these symptoms as a known failure mode: the Autodesk Fusion connector, the link through which Claude acts on the open desktop document, is replaying an earlier script. It shows up in two ways, either as geometry nobody asked for appearing or as read-only calls failing with "cannot modify." The instruction for Claude is to stop and ask the user to restart Fusion rather than carry on generating variants. The skill points to its reference file `reference/cad-adapter.md` for more on the connector's behaviors.